`/zoom/events` is the webhook endpoint path named in the Zoom Rivet lifecycle pattern of the `rivet-sdk` skill, part of the partner-built Zoom plugin for Claude. At step five, after event handlers have been registered and API calls implemented, the Rivet server starts its receiver or receivers and exposes its webhook endpoint or endpoints to Zoom.

```text
/zoom/events
```